Converting inconsistent frontline health data into dashboards that work offline is the aim of a pilot in Burkina Faso that uses Claude. Anthropic published a Q&A about the pilot, which belongs to the International Rescue Committee (IRC). The person answering the questions was the IRC's global lead of technology for programs, Kristy Crabtree, who at the time of the interview had been with the organization for 15 years.